Letter case does not have to match when an organization's policy lists the id of a plugin it seats in Claude Code, because that plugin and its servers (scope `mcp__plugin_<plugin>_`) are matched fold to fold, meaning lowercased with each run of `-` and `_` made one `_`. A side effect is that another plugin whose name begins with the seated one's followed by `-` or `_` reads the same. Managed MCP servers get no folding: only the whole `mcp__<server>__` spelling counts, so a server whose name only starts similarly stays distinct. Both rules belong to the `tool.list` hook of the sec-default mod.